**Q: If I put a bad entry, say an IP address, in a web tool's domain list for Claude Managed Agents, do I only find out when the agent tries to browse?**

You find out earlier, when you submit the configuration. An `allowed_domains` or `blocked_domains` list on `web_search` or `web_fetch` that breaks the domain list rules returns a 400 `invalid_request_error`. That happens on agent create and update, and on session create and update when the request supplies `tools`. The message names the list and the zero-based index of the offending entry, for example:

```
allowed_domains.0: IP addresses are not supported...
```

Here `allowed_domains.0` points to the first item in `allowed_domains`. Replace it with a plain hostname such as `example.com` and resend the request.